A data analyst at a retail chain counts weekly Cowork users and gets a number larger than the headcount. One long-running task in the cloud seems to have been touched by three different people, although only one buyer worked on it.

She has been counting distinct values of `user.id` in the events from Cowork's OpenTelemetry monitoring, which Team and Enterprise plans offer. That attribute is an anonymous device/installation identifier. In a session that runs in the cloud, however, it is a random value that isn't derived from the user's account or device. It can change each time the session stops running and resumes, for example after a task sits idle, so one session's events can carry several `user.id` values.

To count people in cloud sessions, she groups by `user.account_uuid`, an attribute present on first-party deployments only.